`perf_fields`, the list of side-channel metrics (per-case measurements besides output quality) picked in the `/claude-api build-eval` workflow for Claude apps, governs display only. It does not limit the eval runner's recording of `model` and `usage`, which happens whatever was picked. As a result, `cost_usd` can be added at a later time by a developer who left cost out of the first selection and then changed their mind.